For an architecture diagram at a laundromat-management platform, an engineer needs to draw exactly how Anthropic gets from its AWS account to the bucket holding his Claude safety data.

With customer-owned storage on Amazon S3 in Enterprise Frontier Safeguards (beta), the path has two stages. The first crosses accounts: IAM roles in Anthropic's AWS account, with names starting `anthropic-storage-broker-` or `anthropic-review-broker-`, call `sts:AssumeRole` and `sts:SetSourceIdentity`. Those calls go only to the roles that this setup created, in the AWS account that holds the bucket, and the setup files allow Anthropic's callers nothing else.

The second stage stays inside his account. Anthropic's work in Amazon S3 and AWS KMS runs as the setup's roles, which are his own account's principals. His diagram should therefore end the cross-account arrow at those roles and draw the bucket and key access from them.